**The Vercel access token for Claude Tag**

The Vercel access token is the credential that Claude uses through the Claude Tag Vercel connector. Create it in Vercel from a dedicated team member seat, and scope it to the team rather than to your personal account. Vercel publishes its own guide to creating the token at `https://vercel.com/kb/guide/how-do-i-use-a-vercel-api-access-token`.